**Comparison: research entries and other reads in the pre-meeting skill**

The pre-meeting skill of Anthropic's Claude for Financial Advisors plugin draws on systems that hold a household's data, such as a CRM or portfolio platform, and on a research platform holding an asset manager's published research (Capital Group is the example). The prep doc treats their citations and links differently.

**Citations from ordinary reads.** Claude carries each citation in the form the read supplied. It must name the system and retain the citation id and page, so a reader knows which system to check and where. Claude may add the system's name when it is missing and may shorten the document's name, and nothing else in the citation is shortened.

**Research entries.** These come from the `claude-for-financial-advisors:research-read` subagent and are placed with wording, citations and links unchanged, ordered as the topics were searched. Summarizing, merging, rewording and adding are all excluded, as is a "not a recommendation" line.

**Links from ordinary reads.** Anything returned under `sources:` is gathered in one place, beside the system's name on the **Sources and as-of** line of the Data Note, the doc's provenance section. The link goes in whole regardless of the read's status. It is not repeated on lines that cite the system, the held-away alts line included, and it never forms its own list of links.

**Links in research entries.** These stay where the research read put them. An article's title links to its `source_url`, and a chart's "View the chart" link sits next to the point it supports.

**Substitution.** Research cannot fill in for household data. It never replaces a CRM fact, a portfolio figure, a plan value or a meeting note.